**Q: For incoming command channel messages in the Zoom Video SDK for Web, I typed `senderId` as a number and the ID field as `msgId`. That matches the payload, doesn't it?**

It doesn't, on either point. The `command-channel-message` event fires when a command channel message is received, and in its payload `senderId` is a string. The message ID field is spelled `msgid`, all lowercase, and is also a string. `senderName` and `text` are strings as well, and `timestamp` is the only number. The camel-case `msgId` spelling belongs to a different event, `caption-message`.

```typescript
client.on('command-channel-message', (payload: {
  msgid: string;
  senderId: string;
  senderName: string;
  text: string;
  timestamp: number;
}) => {});
```